**Our agent needs the same floor plan in dozens of messages. Can a self-hosted Managed Agents server keep it for us?** *New to this, so apologies if I'm missing a switch somewhere.*

It can, through the Files API. A client uploads an image or a document a single time, then refers to it by its ID in any message, and the agent sees it. On a self-hosted Claude Managed Agents server, the feature is in preview, and there is a switch of sorts: it remains disabled until whoever operates the server supplies a file store, the place where file contents are kept. That store is a bucket, or a directory if your servers all run on one host.